`eager_input_streaming` is a per-tool setting for fine-grained streaming in the Messages API. It matters when a computer use integration adopts the `computer_toolset_20260801` toolset for Claude Haiku 5.5. The `fine-grained-tool-streaming-2025-05-14` beta header has to go at that point, because any request that pairs the header with a toolset entry gets a 400 error. In its place, each user-defined tool that needs fine-grained streaming carries the setting:

```json
"eager_input_streaming": true
```